**Q: My session has several threads, but their tool calls seem to wait in line behind each other. Can they run in parallel?**

Yes, with `maxConcurrentCalls`. Version 1.16.0 of the Anthropic TypeScript SDK (2026-12-01) added it to both the session tool runner and the environment worker. What you are seeing is the default: calls still run one at a time unless you change the setting.

Give it a value above 1, or `null` for no limit, and the calls of different session threads run concurrently:

```ts
maxConcurrentCalls: 4     // a value above 1
maxConcurrentCalls: null  // no limit
```

The concurrency applies to calls that come from different session threads.